A research technician comes in to find that last night's analysis failed partway through. He would rather not start over, and he wants to understand the options in the command he was given. The nextflow-development skill in Anthropic's bio-research plugin runs nf-core pipelines with this command:

```bash
nextflow run nf-core/<pipeline> -r <version> -profile docker --input samplesheet.csv --outdir results --genome <genome> -resume
```

The skill explains four key flags. `-r` pins the pipeline version. `-profile docker` uses Docker, and `singularity` is the alternative for HPC (high-performance computing). `--genome` takes an iGenomes key for the reference. `-resume` continues from a checkpoint, which is the flag that answers the technician's problem. The skill's quick reference shows how to resume a failed run:

```bash
nextflow run nf-core/<pipeline> -resume
```

For common exit codes and fixes, the skill points to `references/troubleshooting.md`.